**Three operational events under EFS on Google Cloud, compared**

Once Enterprise Frontier Safeguards (EFS) is running, a platform that serves Claude to its own end customers has three kinds of event to plan for. The comparison applies to Claude Models on Google Cloud (Google managed), where EFS is in beta (Preview) and retained data goes to the platform's own bucket.

| | Safety Case | Bucket unavailable | Key unavailable |
| --- | --- | --- | --- |
| Timing | 7 calendar days to respond | Grace period of up to 24 hours; 72 hours for writes | Within about an hour |
| Consequence | Anthropic may take action if no response arrives | Requests to EFS-covered models are refused; unwritten records are lost after 72 hours | Requests to any Claude model can be refused |
| Platform's task | Investigate and save a response file | Restore access and tell the Anthropic account team right away | Get the key working, which ends the refusals |

The two outages have the same reach. End customers in a project share its bucket and key for each region, so losing either one affects everybody who uses it and nobody beyond them. The key outage acts sooner and covers more models.

A Safety Case arises when automated review finds possible misuse, and it is handled through bucket files because the Safety Cases API isn't available on this offering. The case shows up in `gs://YOUR_BUCKET/review-cases/`, and the reply is saved to `gs://YOUR_BUCKET/review-responses/CASE_ID.json` in the same bucket. `CASE_ID` is the case's `id`, a UUID with no `rvc_` prefix, and neither path has an organization ID in it. A third path, `slab/`, is where a platform looks for a new file within a few minutes of a test request.